Written approval from Anthropic of a platform's own eligibility criteria for Enterprise Frontier Safeguards (EFS) fixes the order of checks during onboarding. The platform applies those criteria to the end customer first and records three things: the criteria, the date, and the result. A customer who meets the criteria and has a direct agreement with the platform is marked as eligible without Anthropic's eligibility list. For a customer who doesn't meet the criteria, the platform also checks that list.